**How should I tell my team to find old Cowork sessions that ran in the cloud? We're a Claude Enterprise org with a customer-managed key, and people keep searching for things they remember discussing.**

Tell them to search for words in the session's title. In an organization with a customer-managed encryption key (CMEK), Cowork sessions in the cloud aren't indexed, so the title is the only thing search can match.

Say a session is titled "Vendor comparison" and a supplier's name came up only inside the session. A search for "Vendor comparison" can find it, while a search for the supplier's name won't. Cloud runs of scheduled tasks have the same limit, because they count as Cowork sessions in the cloud.